**What does a missing-permission failure look like on Zoom Whiteboard MCP with a server-to-server token?**

One possible runtime error, when a Server-to-Server (S2S) OAuth token lacks the expected scopes, is this message:

```text
Invalid access token, does not contain scopes:[whiteboard:read:admin,whiteboard:read]
```

It is documented in the Whiteboard MCP reference of the Zoom plugin, a partner-built Claude plugin in the anthropics/knowledge-work-plugins repository. The reference presents it as one possible error shape, so it is not described as the only form that such a failure takes. The message names two scopes, `whiteboard:read:admin` and `whiteboard:read`. An S2S app can get through protocol discovery with `tools/list`, yet its read-tool execution still has to be validated separately.